**Q: The model in my agent has no file access. Agent Skills are off the table, right?**

That's mistaken: file access is one route to skill content, not a requirement. Each Agent Skill keeps its instructions in a `SKILL.md` file. When the model in your agent has file-reading capabilities, it can open and read those `SKILL.md` files directly.

When it lacks that capability, you as the agent developer deliver the content yourself, in one of two ways. You can provide a dedicated tool that gives the model the skill's content, or you can inject the skill content into the prompt programmatically. How the model reaches the content is an implementation detail, and the core Agent Skills integration is the same with either approach.